**Q: My understanding is that Windsor.ai for Local Business can edit my shop's listing as well as report on it, but it waits for my OK before changing anything. Have I got that right?**

Yes, that matches the plugin's listing in the Claude marketplace. Windsor.ai for Local Business can answer Google reviews, publish local posts, and keep a business's hours, holiday hours, services and photos current. Those changes are made after the user approves them. So if your shop has different hours over a holiday, the update to the holiday hours goes through once you have approved it, and the same condition applies to a review reply, a local post or a new photo.